**How Claude condensed a long Wolfram Alpha result**

The Claude Cookbook recipe "Using the Wolfram Alpha LLM API as a tool with Claude" (April 3, 2024), configured in Python for `claude-haiku-5-5`, shows Claude reducing a lengthy tool result to a short reply. For the question on the five most populous countries, Claude gave a numbered list: India at 1.43 billion people, China at 1.43 billion, the United States at 340 million, Indonesia at 278 million and Pakistan at 241 million. A brief summary followed, including the combined total of about 3.71 billion. Unrelated data such as GDP and employment was left out.